`fallback_credit_token` is the Claude Messages API parameter, in beta, that carries a refusal's credit token to a retry on another model so that the retry costs less. If the token fails, the default outcome is a 400 error, and the request returns no answer. Code that writes its own refusal retries can catch that error, or it can send `{"token": token, "mode": "best_effort"}` in place of the string to be served at the normal price.